**Comments and YARD in anthropic-sdk-ruby**

The anthropic-sdk-ruby CLAUDE.md calls for comments and YARD documentation in moderation. They are worth writing for the non-obvious, such as an invariant, a wire-format reason or the admission rule for a lookup table. They should not restate what the code does or narrate its history, and over-documenting the obvious is a review finding of its own. Param docs skip internal mechanics and read like this:

```
Defaults to `ENV["…"]`, otherwise …
```

Product names in prose follow the public docs, while identifiers, env vars and error strings never change for a rebrand.